An inventory agent reads a warehouse web app whose stock table has thousands of rows. Each structural read of the page comes back enormous, and the developer has been silently chopping off the end.

With the browser use tool on Claude Platform (`browser_toolset_20260801`), the cut should be announced. The `read_page` member returns the accessibility tree as text, and the developer's executor should cap that output at 50,000 characters and say in the text that it did so. Claude can then narrow the next read using two optional parameters.

`depth` limits how deep the tree goes, with a minimum of 1 and a default of 15. `ref` restricts the read to one element's subtree. A follow-up input scoped to an element tagged `[ref_2]` could be:

```json
{ "ref": "ref_2", "depth": 5 }
```

The API doesn't apply the character cap or check `depth`; both jobs fall to the executor.